Every step of an SQL report-writing agent involves the same long database schema. Its developer wants a number for how much reusing that repeated context would save on Claude Managed Agents.

Prompt caching fits, and its multipliers apply to Managed Agents sessions. Take a 1-hour session on Claude Opus 5.6 with 50,000 input and 15,000 output tokens, which costs $0.58 USD without caching. If 40,000 input tokens are cache reads:

- Uncached input: 10,000 × $4 / 1,000,000 = $0.04
- Cache reads: 40,000 × $4 × 0.05 / 1,000,000 = $0.008
- Output: 15,000 × $20 / 1,000,000 = $0.30
- Runtime: 1.0 hour × $0.08 = $0.08

Input falls from $0.20 to $0.048, and the total becomes $0.428 USD. The 0.05 multiplier belongs to Claude Opus 5.6. Cache read prices differ by model: Claude Opus 5 charges $0.50 per million against $5 base input.